Setup for MCP server integration in Claude Managed Agents (beta header `managed-agents-2026-04-01`) has two steps in a fixed order. Step one is `POST /v1/agents`, which declares the server and its `mcp_toolset` without any auth. Step two is `POST /v1/sessions`, which references that agent and attaches a vault of credentials for the server's URL through `vault_ids`.

Step one body:

```json
{
  "name": "MCP Agent",
  "model": "claude-opus-5-6",
  "mcp_servers": [
    { "type": "url", "name": "my-tools", "url": "https://my-mcp-server.example.com/sse" }
  ],
  "tools": [{ "type": "mcp_toolset", "mcp_server_name": "my-tools" }]
}
```

Step two body:

```json
{
  "agent": "agent_abc123",
  "environment_id": "env_abc123",
  "async_tools": { "type": "enabled" },
  "vault_ids": ["vlt_abc123"]
}
```